A flashcard app uses Claude to write example sentences in several languages. Its developer wants plenty of mistakes to learn from, so he plans to study only the cases that scored lowest on the first run. The eval hill-climbing workflow (`/claude-api hillclimb`) rules that out: baseline score never decides which cases enter train, the slice whose transcripts the change-proposing analyzer reads.

He draws the train/test split at random, stratified by `tags[0]`, which in his eval holds the language. Train does need enough failures to reveal a pattern, somewhere from a handful to a couple dozen, and he gets them by making train larger. Hand-picking the worst cases would push the tuning toward the pathological tail. Within the randomly drawn train slice, the analyzer can still concentrate on the failures.